**Q: Which Claude Code hook is meant for repo setup or maintenance work, and what fires it?**

That is the `Setup` hook event, which Claude Code added in version 2.1.10 for repository setup and maintenance operations. It can be triggered from the command line with any of three CLI flags: `--init`, `--init-only` or `--maintenance`.

```bash
claude --init
claude --init-only
claude --maintenance
```

The event name to look for is `Setup`, with a capital S, and each of the three flags above is a way to trigger it.